**`read_resource` and its two follow-ups in Python**

`read_resource` fetches a Model Context Protocol (MCP) resource by URI from a client session. Anthropic's Python SDK then offers two conversions for the Claude API. `mcp_resource_to_content` produces a content block for a user message, and `mcp_resource_to_file` produces a file object for upload. With an initialized `ClientSession` as `mcp_client` and `AsyncAnthropic()` as `client`:

```python
from anthropic.lib.tools.mcp import mcp_resource_to_content, mcp_resource_to_file

resource = await mcp_client.read_resource(uri="file:///path/to/doc.txt")
content = [
    mcp_resource_to_content(resource),
    {"type": "text", "text": "Summarize this document"},
]

file_resource = await mcp_client.read_resource(uri="file:///path/to/data.json")
uploaded = await client.files.upload(file=mcp_resource_to_file(file_resource))
print(uploaded.id)
```